"S&P Global's AI innovation engine" is the phrase that a Claude marketplace listing uses for Kensho. Kensho appears there as the builder of a plugin that gives large language models and agent-based systems structured access to S&P Global data through an API. That Kensho-built plugin is named S&P - Deterministic Retrieval.